An associate at a small advisory firm is helping a family-owned manufacturer find a buyer. She has a list of interested parties and needs to tell them in writing how to make an offer, first in outline and later in final form. She also has to invite some of them to meet the company's executives.

The process-letter skill is written for this work. It is part of the Investment Banking plugin in Anthropic's GitHub repository anthropics/financial-services, and it drafts process letters and bid instructions for sell-side M&A processes, where the banker acts for the seller. Its coverage matches her three needs: instructions for the initial indication of interest (IOI), final bid procedures, and management meeting logistics. The plugin's README gives this installation command:

```bash
claude --plugin-dir /path/to/investment-banking
```

The plugin can also be copied to a project's `.claude-plugin/` directory.